# Decision guide: is a larger context window enough for your agent?

A context window is the amount of input, in tokens, that a model can take in one request. According to the Claude Cookbook context engineering notebook of March 20, 2026, Claude Sonnet 4.6 and Claude Opus 4.6 each offer a 1M-token window. The notebook marks 200,000 tokens as the cap of earlier models, where an agent run would come to a hard stop.

**If your run peaks above 200K but below 1M tokens,** the window size decides whether it finishes unmanaged. The notebook's baseline research agent, which used no context management, peaked at 335,279 tokens after 5 turns, 8 file reads and 2 notes. That fits the 1M window of Claude Sonnet 4.6 or Claude Opus 4.6 and is well beyond what a 200K model accepts.

**If your tools return large results,** estimate headroom by batches of calls, because a count of turns will mislead you. In the baseline, one turn of four file reads moved the context from 1,058 to 166,043 tokens. A second set of four lifted it from 168,242 to 332,821. A turn that only recorded a note cost roughly 2,000 to 2,500 tokens.

**If those results can be fetched again,** consider tool-result clearing, which drops old results while preserving the record that each call happened. When it fires with a `keep` value, the last `keep` tool uses before that point retain their results and older ones lose theirs. Calls made on the clearing turn or later are not affected by that clearing.

**If the run fits comfortably,** quality may still be a reason to manage context. The notebook describes context rot, found in needle-in-a-haystack benchmarking: recall from the context becomes less accurate as the token count rises, even before a hard limit is reached.